**Where do I get signing keys for a customer's identity provider in Claude's Enterprise Managed Auth? Do checks vary by provider?**

Get the signing keys through the issuer's discovery document, and run the same validation checks for every issuer. This applies when your connector accepts identity provider-issued assertions, which are signed JWTs that the customer's identity provider creates and Claude presents to your authorization server.

Those assertions work with Okta today, but your implementation should suit any identity provider. The shared checks are to confirm that `iss` is registered for the workspace (the customer's tenant in your product), fetch that issuer's keys, verify the signature, and validate `typ`, `aud`, `client_id`, `exp` and `jti`. Enterprise Managed Auth is offered on Claude Team and Enterprise plans.